**Who gave the Tokyo talk about building a legal platform at the Claude Code Hackathon?**

That was Ilham Firdausi Putra of Pasal.id. The session, titled "How I built a legal platform for 280 million people at the Claude Code Hackathon," was part of Code w/ Claude 2026 Tokyo and was given on the Builder stage. The agenda placed it among the afternoon sessions, in the 14:00 – 14:30 slot, Japan Standard Time (JST). At the same time, the Founder stage hosted "Code less, query more with sub-agents and data," which Kenta Yamamoto of primeNumber Inc. presented in Japanese. The 280 million people in Putra's title are Indonesians, according to the session description.